How likely is a registered clinical trial to meet its goal? One skill in the anthropics/life-sciences marketplace answers with an estimated probability, accompanied by a report with citations and by the simulation model behind the number. The repository's README notes that this skill runs in Claude Science. It is called Clinical Trial Forecast, and its plugin ID is `clinical-trial-forecast@life-sciences`.